**One-sentence rule for teams still on Claude Opus 4.5**

*I maintain our internal wiki, and six teams keep asking me which model to move to. Can the decision be boiled down to a single rule?*

Yes: go to Claude Opus 5.6 (`claude-opus-5-6`) unless your organization can't meet that model's data retention requirement, in which case go to Claude Opus 5.5 (`claude-opus-5-5`).

That was Anthropic's guidance when it deprecated Claude Opus 4.5 (`claude-opus-4-5-20251101`) on November 23, 2026. Both models were named as recommended replacements, with Claude Opus 5.6 as the default and data retention as the deciding condition. Deprecated means that a model still works but is no longer recommended and is assigned a retirement date. The notice set that date at January 22, 2027 on the Claude API, so put the deadline beside the rule.